A city parks department wants only field supervisors' sessions to be able to close a sports field through its MCP gateway. Staff use single sign-on with a self-hosted Claude Managed Agents server, which signs a short-lived token naming the agent on each tool call.

With single sign-on, that token can also name the caller who created the session, in the `actor_sub` and `actor_iss` claims. The gateway can match these against its supervisor list. They are not evidence that the supervisor approved the closure, because the model chooses each call.

`actor_sub` can also be absent. Examples include the token of a tool listing, the token of a subagent's call, and every token of a session that the server API key created. Since the closure rule depends on the caller, the gateway should refuse a tool call that arrives without `actor_sub`.